When researchers rate a vulnerability higher than the verification panel's confirming voters do, the lower rating is the one that reaches CLAUDE-SECURITY-RESULTS.md. The scan workflow lowers it before the report is written, which is why the report spec of the Claude Security plugin for Claude Code treats the severity in `findings.json` as final. The writer must not put the researchers' rating back, but must mention the downgrade under **Verification.** for that finding. Both ratings for each such finding are recorded in `coverage.severityLowered`.